**Decision Guide: Spot or Futures Tools in the CoinDesk Data & Indices Connector**

The CoinDesk Data & Indices Connector in the Claude marketplace is aimed at traders, analysts and researchers who want comprehensive, cross-market digital asset intelligence by asking in natural language. Two of its tool families concern spot markets, where assets trade for immediate delivery, and futures, which are derivative contracts. The tool names indicate which family fits a question.

**If the question concerns the spot market,** six tools apply: `fetch_spot_instruments`, `fetch_spot_tick`, `fetch_spot_ohlcv`, `fetch_spot_orderbook`, `fetch_spot_trades` and `fetch_spot_toplist`. The last of these is the only tool in the connector with `toplist` in its name.

**If the question concerns futures,** the family is larger, at nine tools. Five of them mirror spot names: `fetch_futures_instruments`, `fetch_futures_tick`, `fetch_futures_ohlcv`, `fetch_futures_orderbook` and `fetch_futures_trades`. Four more have no spot equivalent: `fetch_futures_oi_tick`, `fetch_futures_oi_ohlcv`, `fetch_futures_fr_tick` and `fetch_futures_fr_ohlcv`. Their abbreviations match the initials of open interest and funding rate, two data types that the connector's listing mentions.

**If the question crosses both markets,** the paired names are the place to look. An analyst comparing orderbooks would find `fetch_spot_orderbook` beside `fetch_futures_orderbook`, and a researcher interested in trade history would find `fetch_spot_trades` beside `fetch_futures_trades`. The same pairing holds for the `ohlcv` tools, whose name is the common abbreviation for open, high, low, close and volume.